**Glossary: streaming vocabulary in the Anthropic Python SDK**

**Server-Sent Events (SSE).** The mechanism that the SDK uses to stream responses from the Claude API. Each event exposes a `type` attribute.

**`stream=True`.** An argument to `client.messages.create(...)` that makes the call return an iterable of events. With the synchronous `Anthropic` client, read it using `for event in stream:`. With `AsyncAnthropic`, write `stream = await client.messages.create(..., stream=True)` and continue with `async for event in stream:`. Of the SDK's two streaming styles, this one needs less memory, because it never assembles a final message object.

**`client.messages.stream(...)`.** The higher-level streaming helper, used as a context manager. On top of the stream it supplies accumulation, meaning that it gathers the pieces into a whole, and SDK-specific events.

**`stream.text_stream`.** The helper's sequence of text fragments, suited to printing a reply while it arrives.

**`stream.get_final_message()`.** The helper's method for obtaining the complete message. On the async client it is awaited inside the `async with` block. Code that streams through `create(..., stream=True)` doesn't have this message built for it.

**`message.to_json()`.** A method that renders the message as JSON.

The last four entries appear together in this async program:

```python
import asyncio
from anthropic import AsyncAnthropic

client = AsyncAnthropic()


async def main() -> None:
    async with client.messages.stream(
        max_tokens=1024,
        messages=[{"role": "user", "content": "Say hello there!"}],
        model="claude-opus-5-6",
    ) as stream:
        async for text in stream.text_stream:
            print(text, end="", flush=True)
        print()

        message = await stream.get_final_message()
        print(message.to_json())


asyncio.run(main())
```